**Which Claude plugin has tools for MCP deployments and their logs?**

A user who wants to deploy a Model Context Protocol (MCP) server, look up or list deployments, stop one, or fetch its logs will find tools named for each of those actions in a single Claude marketplace plugin. Deploying and stopping correspond to `deploy` and `stop_deployment`. Lookup and listing correspond to `get_deployment` and `list_deployments`. Logs come in two kinds, with `get_deployment_build_logs` for the build and `get_deployment_runtime_logs` for runtime. These six deployment tools belong to the Manufact plugin, which works with MCP servers and MCP Apps in the cloud also named Manufact.